When a link should put a task description into the prompt box of a new Claude Code session in the Claude mobile app, two parameter names work on `https://claude.ai/code/new`. The longer one is `prompt`, and it is an alias for the main name, `q`. Whichever is chosen, encode the text for a URL and write spaces as `%20` rather than `+`. These two links fill in identical text:

```text
https://claude.ai/code/new?prompt=Find%20why%20the%20deploy%20failed
https://claude.ai/code/new?q=Find%20why%20the%20deploy%20failed
```